**Q: Which fields go in `plugin.json` in the create-cowork-plugin examples?**

The example templates of the create-cowork-plugin skill, in Anthropic's knowledge-work-plugins repository, give the manifest at `.claude-plugin/plugin.json` four fields: `name`, `version` (set to `"0.1.0"`), `description`, and an `author` object that holds a `name` field. The minimal `meeting-notes` and standard `code-quality` examples contain only those four. The full-featured `engineering-workflow` example also adds a `keywords` array:

```json
{
  "name": "engineering-workflow",
  "version": "0.1.0",
  "description": "Streamline engineering workflows: standup prep, ticket management, and code quality",
  "author": {
    "name": "User"
  },
  "keywords": ["engineering", "workflow", "tickets", "standup"]
}
```

All three examples use `"User"` as the author's name.